Couples talk to a wedding-planning assistant for dozens of turns, and the code review for its latest release is dominated by one function that removes an old cache tag from the history and attaches a new one to the newest message. On the Claude API, that bookkeeping is unnecessary where automatic prompt caching is available. The request carries a single top-level field:

```json
"cache_control": {"type": "ephemeral"}
```

The system sets the breakpoint (the end of the cached prefix) on the last cacheable block, and as each new turn is appended, the breakpoint moves forward. Every request can therefore reuse the conversation that came before it. This is the right default for multi-turn chat. Explicit block-level markers remain the better tool in specific cases, such as prompts that end in one-off content or single turns that append more than 20 positions.